# Troubleshooting: the files in a Claude Code worktree have unexpected content

**Symptom.** `claude --worktree` succeeds and the session starts in its own working directory, but some files don't hold the content you expected.

## Case 1: Git LFS pointer files

*Cause.* Git LFS was set up with `git lfs install --local`. That flag writes the LFS filter into the repository's own `.git/config`. A filter driver is a shell command, and anything with write access to the repository, Claude included, could have placed one there. Claude Code therefore skips the repository's own filter drivers while creating a worktree, which leaves LFS pointer files in place of the real files. The rule covers any filter driver defined in the repository's config, not only LFS. Before v2.1.247, Claude Code ran those drivers during creation.

*Fix.* Run this inside the worktree:

```bash
git lfs pull
```

*Not affected.* A plain `git lfs install` writes to your global git config, so it doesn't produce this symptom.

## Case 2: original content where `git replace` should apply

*Cause.* The repository has entries under `refs/replace/` that name replacement objects. Claude Code checks out worktree files with `GIT_NO_REPLACE_OBJECTS=1`, so the originals appear. Any value you exported for the variable is ignored.

*Fix.* Make the worktree yourself with `git worktree add`, then start Claude Code inside that directory.